**Reading preserved-thinking reports: what each label tells you and what it does not**

When a harness replays `thinking` blocks to a Claude model that runs the prefix check, such as Claude Fable 5.1, the Claude API can report that a block was not usable. The *model check* asks whether the current model reads blocks from the producing model. The *prefix check*, which comes second, asks whether the content before the block, tools included, still matches.

| Report | Meaning | Limit of the label |
|---|---|---|
| `prefix_binding_mismatch`, `pattern=tool_schema_changed` | An existing tool's text was edited mid-conversation. | It does not separate a new description from a new `input_schema`. Compare both. |
| `prefix_binding_mismatch`, `tool_set_changed` | A plain tool was added or removed. | One label covers both directions. Thinking from before the change is invalid in either case. |
| `model_binding_mismatch` alone | The current model cannot read the block. | It says nothing about edits. |

The last row needs care. An unreadable block is never judged on its prefix, so a request that moves down to an older model and also edits earlier content shows only `model_binding_mismatch`. Setting `prefix_mismatch_behavior` to `"error"` does not expose the edit on that request.

Two tool differences that show up in a request diff are not prefix breaks. Sending the same definitions in a different order passes the check. A tool marked `defer_loading: true` is left out of the comparison up to the point where something references it. When a report appears and the diff shows only a reordering or an unreferenced deferred tool, the cause is somewhere else in the history.